Project tags lets people in an eligible Claude Enterprise organization label their projects, chats, and sessions with a code. The code is one that the organization already uses, and Anthropic gives two examples: a charge code and a client-matter number. A project in Claude can therefore carry the same identifier that the organization uses for that work elsewhere.